**My PDF is mostly blank space. Why count pages at all?**

*I budgeted Claude API input tokens purely from the word count of my slide handouts. A colleague says that undercounts.*

Your colleague is right. Two quantities determine a PDF's token count: the total text extracted from the document and the number of pages. Page count matters because every page is also converted to an image, so each page costs text tokens for its extracted text plus image tokens for its picture. A handout with few words on many pages still pays the image cost page by page.

For scale, a page's text typically takes 1,500–3,000 tokens depending on content density, and its image takes at most 1,568 visual tokens on every Claude model.